**Worked example: moving a C# file from `client.Messages` to `client.Beta.Messages` to gain compaction**

A console app built on the Anthropic C# SDK (Anthropic 13.1.0) calls `claude-opus-5-6` through `client.Messages.Create` and now needs compaction, a beta feature configured as a context-management edit on the request. The call has to move to `client.Beta.Messages.Create`, which takes types from `Anthropic.Models.Beta.Messages`.

Step one is the `using` line. Adding the beta namespace next to `Anthropic.Models.Messages` would make every name defined in both ambiguous and raise CS0104. The safest edit replaces the old import. A file that still needs non-beta types keeps them behind an alias.

Step two is renaming, and it is selective because the prefix is inconsistent. `UserMessageParam` becomes `BetaUserMessageParam`, `ToolUseBlock` becomes `BetaToolUseBlock`, the response is a `BetaMessage`, and every block param type gains `Beta` as well. Other names stay exactly as they were: `MessageCreateParams`, `MessageCountTokensParams`, `Speed`, `Display`, `Effort`, and helper unions such as `Tool` and `ContentBlock`. The blocks inside a beta response are nonetheless typed `BetaContentBlock`.

Step three adds the beta flag and the edit:

```csharp
using Anthropic.Models.Beta.Messages;
using NonBeta = Anthropic.Models.Messages;  // only if non-beta types remain

var betaParams = new MessageCreateParams   // the beta type, unprefixed
{
    Model = "claude-opus-5-6",
    MaxTokens = 16000,
    Betas = ["compact-2026-01-12"],
    ContextManagement = new BetaContextManagementConfig
    {
        Edits = [new BetaCompact20260112Edit()],
    },
    Messages = messages,
};
BetaMessage resp = await client.Beta.Messages.Create(betaParams);
```

With these imports, a bare `MessageCreateParams` resolves to the beta class, and any remaining call to `client.Messages.Create` is built from `NonBeta.MessageCreateParams`.